# Worked example: reviewing a camera-overlay Zoom App

Suppose a developer submits a Zoom App, a web app that runs inside the Zoom client, which draws a virtual camera overlay using camera mode. A reviewer checks it against the zoom-apps-sdk skill from the partner-built Zoom plugin in anthropics/knowledge-work-plugins and raises three findings.

**Finding 1: unguarded initialization.** The app calls `zoomSdk.config()` with no error handling. According to the skill, that call throws outside the Zoom client, because the SDK works only inside Zoom. The reviewer asks for the pattern that the skill says always to use, a try/catch with a browser fallback:

```javascript
try { await zoomSdk.config({...}); } catch { showBrowserPreview(); }
```

**Finding 2: drawing without retries.** The app calls `drawImage` once, right at startup. The skill warns of a race condition here. Camera mode relies on CEF, which needs time to initialize, so `drawImage` and `drawWebView` may fail if called too early. The requested change is a retry with exponential backoff, in which the wait grows after each failed attempt.

**Finding 3: unchecked OAuth callback.** The callback ignores the OAuth `state` parameter. To prevent CSRF (cross-site request forgery) attacks, the skill says always to validate it: create a cryptographically random state, store it, and verify it on callback.

The reviewer then points to the skill's four documentation folders. `examples/` has working code, including `layers-camera.md` for camera mode. `concepts/` explains architecture, running contexts and security. `troubleshooting/` covers common issues, debugging (including browser preview) and migration. `references/` lists APIs, events, the Layers API, OAuth and Zoom Mail.